**Pull request description: share one browser driver across a batch of pages (TypeScript)**

*What changed.* The heading collector used to construct a browser driver for every site. It now builds one driver and hands it to a fresh tool runner for each site. The code uses the browser toolset in Anthropic's TypeScript SDK, which is in beta. The driver is the object that operates the browser, and `ExampleBrowser` below is a made-up stand-in for a real provider's class.

```typescript
import Anthropic from "@anthropic-ai/sdk";
import { ExampleBrowser } from "example-browser-provider"; // made-up provider

const client = new Anthropic();
const browser = new ExampleBrowser();
try {
  for (const site of ["example.com", "example.org"]) {
    const runner = client.beta.messages.toolRunner({
      model: "claude-opus-5-6",
      max_tokens: 1024,
      tools: [browser],
      messages: [{ role: "user", content: `Open ${site} and tell me its heading.` }]
    });
    for await (const message of runner) {
      console.log(message);
    }
  }
} finally {
  await browser.close();
}
```

*Why reuse works.* The tool runner leaves the toolset open when a run ends, so a single instance can serve several runs.

*What reviewers should check.*

- The instance `browser` is itself the entry in `tools`.
- `client.beta.messages.toolRunner({...})` creates the runner that drives the agentic loop. Colleagues who maintain Python agents know it as `client.beta.messages.tool_runner(...)`.
- Messages are consumed with `for await (const message of runner)` inside the `try` block.
- `await browser.close()` appears once, in `finally`, outside the loop over sites. The runner never closes the toolset, so this line is the program's own cleanup and has to stay.